**Start simple, test, refine**

Begin with a simple way of splitting documents, try it against the documents and use cases you actually have, and adjust it according to how good the results from your Retrieval Augmented Generation (RAG) system are. The right method is determined by the particular use case, and reaching it often takes repeated rounds. This is how Claude Academy's "Claude with Amazon Bedrock" course recommends selecting a text chunking strategy.